A pace goal, the month-by-month measure of whether a Claude Enterprise rollout is on track, can be set before members have access to Claude. While setting it, the admin chooses the one group most expected to lag and decides in advance what a flat number there would prompt first. The checkpoints are finalized with stakeholders rather than alone, since unit leaders own what their teams can absorb.